# Design note: the two jobs of rendered.yaml in an MCP tunnel deployment

Every Kubernetes deployment of the Claude Enterprise MCP tunnel stack begins by turning the verified Helm chart into plain manifests. Run this where `values.yaml` is stored:

```bash
helm template mcp-tunnel \
  oci://us-docker.pkg.dev/anthropic-public-registry/charts/tunnel:<chart-version>@<chart-digest> \
  -n mcp-tunnel \
  -f values.yaml > rendered.yaml
```

## Job one: evidence for review

The output shows what the chart will deploy. Read through it and match the digest on each `image` to one that you verified. If your network has a forward proxy and you built an image for it on a verified base, that image has a digest of your own.

## Job two: the deployment itself, in one case

The file can also be applied directly, but only under the **Your own server certificate** option. There you issue and renew the proxy's certificate from a dedicated certificate authority (CA), and the deployment has no setup component. Both `kubectl apply` and Kustomize carry this requirement.

```bash
kubectl apply -f rendered.yaml
kubectl -n mcp-tunnel rollout status deployment/mcp-tunnel
```

## When the file is for review only

With **Setup token** or **Your own CA**, `rendered.yaml` serves the review alone, and Helm or Argo CD performs the install. The Helm command repeats the chart reference, namespace and values used for rendering:

```bash
helm install mcp-tunnel \
  oci://us-docker.pkg.dev/anthropic-public-registry/charts/tunnel:<chart-version>@<chart-digest> \
  -n mcp-tunnel \
  -f values.yaml &&
  kubectl -n mcp-tunnel rollout status deployment/mcp-tunnel
```

Whatever release name you choose has to include `mcp-tunnel`. The Helm path and the direct-apply path both end with `rollout status` on `deployment/mcp-tunnel`, which follows the rollout.